Implementing Liquid templates, theme assets, forms, components, controllers and styling for a StoreConnect storefront is theme and frontend work, which the StoreConnect Agent Skills plugin in the Claude marketplace gives to `sc-theme-developer`. A new store or major redesign calls for planning, for coordination across content, data, theme and quality work, and for a safe sequence of implementation. The plugin's agent for that is `sc-store-designer`.